**Advisor `max_tokens` benchmark results**

The `max_tokens` field of the beta advisor tool (`advisor_20260301`, Claude Messages API) caps what the advisor model writes each time the executor model consults it. Anthropic tested three configurations on a hard reasoning benchmark, with n = 40 for each:

| `max_tokens` | Mean advisor output tokens | Calls truncated |
| --- | --- | --- |
| unset | ~4,200 to 5,900 | n/a |
| 2048 | ~630 to 840 | ~0% |
| 1024 | ~370 to 480 | ~10% |

The 1024 cap cut output roughly 10x. Accuracy differences among the configurations were within noise at this sample size, so run your own validation.